Who attended a board meeting is shown in three groups: directors present, directors absent (if any), and an "also present" list giving management, outside counsel and guests along with their roles. Ahead of that list, the opening names the chair and the time of the call to order, says whether notice was properly given or waived (a waiver becomes an exhibit if applicable), confirms quorum as N of M directors, and identifies the secretary. This layout belongs to the standard structure of board-minutes, a corporate-legal plugin skill in Anthropic's claude-for-legal repository.